**I do prior patent research with an LLM most weeks. If I connect the Clerq MCP, am I just getting a wrapper around some public patent search?**

According to its Claude marketplace listing, the search engine is Clerq's own. Connecting to the Clerq MCP, a patent plugin for Claude, gives your large language models access to Clerq's proprietary semantic patent search engine, along with Clerq's retrieval capabilities.

The listing also makes a claim about the benefit: it says that connecting "will dramatically improve patent research workflows." That sentence is the listing's own promise about the plugin, and the reason it offers is the access itself, meaning that an LLM can use Clerq's search engine and retrieval in the course of patent research.